To find which documents in a corpus best match a query, you can ask Claude to judge short summaries instead of complete texts. Begin by having Claude write one concise summary per document across the whole corpus. After those exist, take the query and have Claude rank every summary by its relevance to that query. With a collection of contracts, for instance, each contract would get its own summary before any ranking happens. This summarize-then-rank procedure is a retrieval-augmented generation (RAG) method named summary indexed documents.